**Q: I keep seeing "MCP" everywhere. What is it, and does the "Claude on Google Cloud" course teach me to build with it or just mention it?**

MCP stands for Model Context Protocol. The Claude Academy course "Claude on Google Cloud" devotes a section to it, titled "Model Context Protocol", and presents it as the protocol for building modular AI applications. You build with it: the section teaches creating custom tools, resources and prompt templates, implementing both MCP servers and MCP clients, and handling the full integration lifecycle. One requirement to prepare for is that the project in this section calls the Claude API directly, so you need a Claude API key alongside your Google Cloud account.